An analyst at a biotech investment firm is asked how much of the genetic basis of disease has been traced to a concrete biological mechanism, and how much of that is already treatable. Professor Joseph Powell of the Garvan Institute gave a figure in Anthropic's customer Q&A. By analysing its genomic data on individual cells, he said, his team had identified the specific mechanisms by which about 40% of all disease genetic factors act at the level of individual cells. On treatability, Powell said that in some cases treatments already on the market address some of those mechanisms, but "in the vast majority of cases, there are not." For the analyst, the 40% is Powell's own claim about his team's findings, and his second point marks where existing drugs do not yet reach.